Someone on a job board's staff currently checks by hand each morning whether the bulk rewrite of job ads has finished before launching the publishing step. The developer wants one Python script that submits the work, waits, and carries on unattended.

Because Claude's Message Batches API processes Messages API requests asynchronously, the script has to ask for the batch's state repeatedly. In the Anthropic Python SDK, it retrieves the batch by its `id`, pauses, and repeats until `processing_status` equals `"ended"`:

```python
import time

while True:
    batch = client.messages.batches.retrieve(message_batch.id)
    if batch.processing_status == "ended":
        break
    time.sleep(60)
```

Here `message_batch` is the object returned by `client.messages.batches.create`, and the 60-second pause is an example interval. Most batches are done within 1 hour, though the loop should be allowed to run for up to the 24-hour maximum.